A meal-planning app routes each turn to a different Claude model depending on difficulty, and its developer wants to know when one model's reasoning survives the handover to the next. With Claude Opus 5.6 in the mix, the answer depends on direction.

**Into Claude Opus 5.6:** Reasoning carries over from Claude Opus 5.5, Claude Sonnet 5.6, Claude Haiku 5.5, and earlier models in those classes. Among Claude Fable and Claude Mythos models, it carries over only from Claude Fable 5.2 and Claude Mythos 5.2.

**Out of Claude Opus 5.6:** Its reasoning carries over to no other model. That holds even in a rollback, or in a refusal fallback, where a declined request is retried on another model.

So if Claude Haiku 5.5 drafts a weekly menu and Claude Opus 5.6 refines it, the earlier reasoning is available. If Claude Haiku 5.5 takes the next turn, it works without Claude Opus 5.6's reasoning.